The `client.messages.create` method in the Anthropic Python SDK makes a low-latency call when it targets Claude Haiku 5.5 with effort, that model's main speed and cost control, set to `low`. The limit `max_tokens=1024` leaves room for thinking. The last line prints the first content block whose type is `"text"`.

```python
client = anthropic.Anthropic()

message = client.messages.create(
    model="claude-haiku-5-5",
    max_tokens=1024,
    output_config={"effort": "low"},
    messages=[
        {
            "role": "user",
            "content": "Summarize this customer feedback in 2 sentences: [feedback text]",
        }
    ],
)
print(next(block.text for block in message.content if block.type == "text"))
```